`commentContains` is the notes filter in a TRES Finance dashboard ledger URL, as documented by the tres-ledger-link skill in the TRES Finance plugin for Claude Code. The skill builds links to the ledger's Transactions tab. This parameter takes four kinds of value: `1` keeps transactions that have notes, `-1` keeps those with no notes, `0` shows everything and is therefore left out of the URL, and any text string searches the content of the notes.

```
https://<org-subdomain>.tres.finance/ledger?commentContains=1
```